**`!` patterns and anchored paths in Claude Code**

A `!` negation pattern, which excludes paths from earlier deny or ask permission rules in Claude Code, is always read relative to the current directory. That stays true when `/` (settings source), `~/` (home directory), or `//` (filesystem root) comes right after the `!`. As a result, the negation can't reach a rule anchored with any of those prefixes.

```text
Read(~/notes/**)
Read(!~/notes/public/**)
```

With these two rules, the second carves nothing out of the first.